YUV frames from the Zoom Video SDK can be large, so a Linux app has to manage their memory carefully. According to the Zoom plugin's Linux Video SDK guide, the memory mode should always be Heap. Two fields of `init_params` carry the setting at initialization, `videoRawDataMemoryMode` for video and `shareRawDataMemoryMode` for shared content, and both receive `ZoomVideoSDKRawDataMemoryModeHeap`.

```cpp
init_params.videoRawDataMemoryMode = ZoomVideoSDKRawDataMemoryModeHeap;
init_params.shareRawDataMemoryMode = ZoomVideoSDKRawDataMemoryModeHeap;
```